A 401 error partway through scripting a Google Cloud Storage bucket setup with the Claude Platform Admin API calls for a fresh credential. The requests that configure customer-owned storage for Enterprise Frontier Safeguards (in beta) run on an access token that lasts only a short time. Obtain another access token with the `org:admin` scope and put it in `ANTHROPIC_AUTH_TOKEN`, the environment variable used by the `ant` CLI, the SDKs and Anthropic's cURL examples.